Forty seconds pass before a dependency audit bot on the Claude API answers. Its trace shows a long ladder: fetch a package, read its dependencies, fetch each of those, and so on. Token use climbs with every rung.

The pattern comes from standard tool use. Each step is a cycle in which Claude calls a tool, the result enters Claude's context, Claude reasons, and the next call follows. Chained calls accumulate both latency and tokens, and most of the intermediate data, such as the manifest of a package that turned out fine, is never needed again.

When a task chains many calls, programmatic tool calling is the recommended choice. Claude writes the walk as a script that runs in the code execution container. Each tool result returns to the script rather than to Claude's context, and only the final output, here the list of outdated packages, goes back to Claude.